A project coordinator is drawing up the list of twelve pilot users for Claude Desktop and asks whether she must create separate app logins for them. She doesn't: when connected to Claude for Government, Claude Desktop signs users in to the same accounts as the Claude for Government portal.

What she does need is to confirm, before deployment, that each account is ready. Two things must be true for every user. A routing rule must cover the user, which is what allows them to sign in. The user must also have a seat tier with at least one model enabled. The people to check both points with are the agency's tenant administrators. The list should include the test account of the administrator who is doing the deployment, since the same two conditions apply to it.